Retiring an older model and its prompt in favor of a current one is the moment when a Claude-powered app's cost usually gets searched systematically. If the app has an eval, the team can look for a cheaper configuration during the migration while holding quality equal or better. Naming cost as the goal of an eval hillclimb loop sends the loop down exactly this path. The procedure it then follows is the eval-driven cost-reduction search.